**Our moderation pipeline tells Claude to end with "VERDICT: keep" or "VERDICT: remove", then splits the string. It mostly works. Should I tighten the prompt?**

Change the mechanism instead. Splitting or regex-matching Claude's free-form text to recover a decision is a clear sign that the Claude API's tool use should carry that decision. The structure you're digging out of prose belongs in a tool schema, which is the definition of a tool's input shape that you send in the `tools` array.

Define a tool for recording the verdict, with a field that holds the choice. When Claude calls it, the response includes a `tool_use` block with the tool name and a JSON object of arguments. Your code reads the verdict from those arguments, with no string parsing involved.